To fund a first round of Claude API calls out of pocket, a developer needs to spend $5 USD or more on credits, since that figure is the minimum purchase. The transaction happens in the Claude Console, on the page called Billing (`platform.claude.com/spending/billing`). Buying is one of several starting points: Max, Ultra, and Team subscribers can claim included monthly credits, and enterprise evaluators can ask sales about a trial.